Default effort varies by model on the Claude API. Effort is the parameter that gives cost-quality control, and the Anthropic Go SDK sets it with `Effort` under `OutputConfig`. When a request leaves it out, Claude Opus 5 uses `high`. Claude Opus 5.5, Claude Opus 5.6 and Claude Sonnet 5.6 each use `medium`, a lower default than the one on Claude Opus 5.